**Worked example: adapting an EKS values file for GKE Autopilot**

A platform team runs Claude Managed Agents (beta) sandboxes on Amazon EKS with Anthropic's `cma-sandboxes` Helm chart, which starts a pod per session. It now wants a second install on a Google Kubernetes Engine (GKE) Autopilot cluster. The EKS file holds the three settings without which the install fails:

```yaml
platform: eks
egress:
  clusterCIDRs:
    - 203.0.113.10/32
  cmaServer:
    public: true
```

*Platform.* The value becomes `gke`. A cluster that is neither GKE nor EKS would use `generic`.

*Blocked addresses.* `egress.clusterCIDRs` names addresses that sandboxes must not reach, beyond the private ranges that the chart blocks without being told. The EKS entry is that cluster's Kubernetes API endpoint, so the team swaps in the new cluster's endpoint.

*Claude API address.* `egress.cmaServer.public` stays `true`, since the Claude API has a public address.

*DNS.* Autopilot clusters need a top-level `gke` setting. They use Cloud DNS for GKE, whose value is `cloudDns` with or without NodeLocal DNSCache. Only a kube-dns cluster without that cache can leave the setting out; kube-dns with the cache takes `gke: {dns: nodeLocalCache, kubeDnsUpstreamIP: <address>}`.

```yaml
platform: gke
gke: {dns: cloudDns}
egress:
  clusterCIDRs:
    - 198.51.100.25/32
  cmaServer:
    public: true
```

One behavior doesn't carry over. On EKS the chart keeps pods ready for new sessions, two by the default of `sandbox.warmPoolSize`. On GKE it keeps none.